**Is base64 really the only image format the Claude API understands?**

*I've been encoding every picture into a giant string because I thought that was mandatory. Is it?*

On the Claude API it is one of three choices. Each image goes in an `image` content block, and the block's `source` object says where the image comes from:

```python
{"type": "base64", "media_type": "image/png", "data": image_data}   # embedded in the request body
{"type": "url", "url": "https://platform.claude.com/docs/images/vision-example.jpg"}  # hosted online
{"type": "file", "file_id": file_upload.id}  # ID returned by the Files API
```

The `base64` type embeds the encoded image, `url` points to an image hosted online, and `file` refers to an image you uploaded once through the Files API and can reference many times.

Your assumption does hold on Amazon Bedrock and on Claude Models on Google Cloud (Google managed), where base64 is the only source available.